# Reference card: when a reused GitHub name passes in a Claude Tag Bundle update

**Scope:** Update Bundle Repositories in the Claude Tag API, which is in beta and available only to Claude Enterprise organizations. A Bundle holds the lists of GitHub repositories that Claude can write to or read.

**Terms**

* *Former name:* a name that a repository or GitHub organization had before it changed on GitHub.
* *Stored name:* the name that the Bundle recorded at the last change to the list holding the repository.

The API normally refuses a former name. The exceptions need two preconditions: another repository or GitHub organization has taken the name, and you're allowed to add it. With both met, any row below is enough for acceptance.

| Case | Illustration |
| --- | --- |
| The current name is sent too | `acme/api` became `acme/api-v1`, and you send both names |
| The stored name is already the new one | The list changed after the rename, so the Bundle stores `acme/api-v1` |
| The original was deleted or transferred | `acme/api` was deleted, and a different repository now uses the name |
| A middle name is sent | `acme/api` became `acme/core`, then `acme/engine`, with no stored-name update in between, and you send `acme/core` |
| An organization name was taken | You send `acme/*`, and another connected GitHub organization is now called `acme` |

**What acceptance does**

1. The Bundle gains access to whatever holds the name now, which isn't the repository or organization that your saved list meant.
2. A renamed repository or GitHub organization that you left out of the request is removed from the Bundle.

In the first row both names are present, so both repositories are granted. In the middle-name row, sending `acme/core` without `acme/engine` grants the newcomer and drops the original.